**True or false: five claims about using the OpenAI SDK with Claude**

Anthropic's OpenAI SDK compatibility layer lets an official OpenAI SDK send chat requests to the Claude API after a change of base URL, key and model name. Its main purpose is testing and comparing model capabilities.

**"Only a few Claude models are reachable this way."** False. Every model is covered. On the Claude API, the feature is listed under the Messages API with the status Available for all models.

**"The `authorization` header works."** True. It is fully supported. The key to use is a Developer API key from the Claude Console rather than an OpenAI key.

**"Every OpenAI rate-limit header keeps its name."** False. Two of them are never returned: `x-ratelimit-limit-requests` and `x-ratelimit-limit-tokens`. Look in `x-ratelimit-requests` for the cap on requests and in `x-ratelimit-tokens` for the cap on tokens, and update any code that reads the old names.

**"Because errors look like OpenAI errors, their wording matches too."** False. The layer keeps the error format consistent with the OpenAI API, but the detailed messages are not equivalent. Code that branches on a phrase from an OpenAI error message should be rewritten, and the message text should be used for logging and debugging only.

**"The usage object splits token counts into finer categories."** False. Both breakdown fields, `usage.completion_tokens_details` and `usage.prompt_tokens_details`, come back empty on every call.